**What does an IAM policy look like that confines a tenant's role to its own workspace on Claude Platform on AWS?**

It has two statements:

```json
{
  "Version": "2012-10-17",
  "Statement": [
    {
      "Effect": "Allow",
      "Action": "aws-external-anthropic:*",
      "Resource": "arn:aws:aws-external-anthropic:us-west-2:123456789012:workspace/wrkspc_01AbCdEf23GhIj"
    },
    {
      "Effect": "Allow",
      "Action": "aws-external-anthropic:CallWithBearerToken",
      "Resource": "*"
    }
  ]
}
```

The first allows the namespace wildcard on one workspace ARN. The second enables API key authentication, since `CallWithBearerToken` does not bind to a workspace ARN. Drop it if the role uses AWS SigV4 only.

Neither statement grants `AssumeConsole`, the action for opening the Claude Console. It does not bind to a workspace ARN either, and a role limited to one workspace should not have it.